For a tabletop campaign manager, one developer wants Claude to run a few dice-table scripts and to edit session notes on disk. Her first draft of the request labels the two abilities "shell" and "edit_file", because those names read well in her code.

The Claude API already defines a tool for each job, and each has a fixed pairing of `type` and `name`. The bash tool, for shell commands, has type `bash_20250124` and name `bash`. The text editor tool, for file work, has type `text_editor_20250728` and name `str_replace_based_edit_tool`.

```json
{"type": "bash_20250124", "name": "bash"}
```

```json
{"type": "text_editor_20250728", "name": "str_replace_based_edit_tool"}
```

She replaces her own labels with these two declarations and adds no `input_schema`, since the schemas are built into the model. Both tools are client-side: Claude returns a `tool_use` block, her application does the work locally, and it replies with a `tool_result`.